Removing two retired repositories from Claude's reach in Slack looked like the safest possible change for a car rental company's developer. The request added nothing, yet it came back `403` with `compliance_configuration_restricted`.

The repositories belong to a Claude Tag Bundle, a set of instructions and access attached to Slack channels or workspaces, edited through the Claude Tag API (beta, Claude Enterprise only). An organization with a restricted compliance configuration, such as zero data retention, gets this `403` for every `POST`. A replacement of repositories or plugins that only removes is refused just like one that adds.

The code has a second possible origin: an organization that uses a customer-managed encryption key (CMEK) can receive it on a request that adds. The restricted configuration doesn't prevent reads or deleting a credential or domain entry. To learn what the organization can change, the developer asks the Anthropic account team.